**Q: I've tweaked a bunch of Claude Code options and my teammates keep asking me to copy my setup over Slack. Is there a better way to share it?**

Commit your `settings.json` to git. Claude Code is meant to work well with no customization at all, but once you do start customizing it, the Claude Code team's advice is to put that file under version control so everyone on the team gets the benefit. Shared items can be practical or cosmetic. A reference to an internal plugin marketplace, once checked in, is added automatically for every developer. An `"additionalDirectories"` entry gives Claude access to extra folders for the whole team, and even custom spinner verbs can be shared this way.